**Sort order of the Compliance API Activity Feed? And what if two events have the same timestamp?**

Newest first. The Activity Feed, which is the Claude Compliance API's log of organization events, puts the most recent activity at the top of its results and works back in time from there.

When two or more activities have an identical `created_at` value, the activity ID breaks the tie. So the ordering rests on `created_at` first and the ID second. If your code assumes that the first record on a page is the oldest, reverse that assumption, and remember that `created_at` alone does not decide the position of activities sharing a timestamp.